Before the `ant` CLI prints outside text to the terminal, that text has to pass through the `termsafe` package, `render.Escape`, `timeline.Sanitize` or `%q`. Outside text here means an agent session's events, an input file or any API field, not only a name. Skipping the escape is an Important review finding, and so is adding a file to `unescapedOutputFiles` in `internal/termsafe/termsafe_test.go`. This display escaping does not count as a runtime check of the value, according to REVIEW.md in the anthropics/anthropic-cli repository.